**Worked example: loading a backup during a Docker Compose rollback**

Mara runs self-hosted Claude Managed Agents on Docker Compose. She upgraded, the new release is running, and she has decided to roll back. The old release refuses the migrated database, so she must restore the backup, which will replace the database and let her start the release that the backup came from.

Her clients and her own workers are stopped, and her terminal is already prepared for Compose commands. She last started the stack in the new release's Compose directory, so that is where she runs `docker compose down`. Had her last redeploy failed, the right place would have been the old directory. She then changes to the old Compose directory, where she stays, and starts the database alone:

```bash
docker compose up -d --wait postgres
```

One command creates a second database and loads the backup into it. Mara swaps in the paths of her backup and key, and she leaves `$POSTGRES_USER` and `$POSTGRES_DB` untouched, because the container supplies them.

```bash
docker compose exec -T postgres sh -c 'psql -U "$POSTGRES_USER" -d postgres \
    -c "DROP DATABASE IF EXISTS ${POSTGRES_DB}_restored" -c "CREATE DATABASE ${POSTGRES_DB}_restored"' \
  && age -d -i cma-backup.agekey cma_server-<old-version>.dump.age \
  | docker compose exec -T postgres sh -c 'pg_restore -U "$POSTGRES_USER" -d "${POSTGRES_DB}_restored" --no-owner --exit-on-error'
```

The output shows `DROP DATABASE` and `CREATE DATABASE`, and no error follows, which marks a successful load. After an error she would have fixed the cause and run the same command again.

Mara can still change her mind. Swapping, in which the restored database takes the current database's name, has not happened yet. Until it does, `docker compose down` in the old directory followed by `docker compose up --build -d` in the new directory brings the new release back.